A company runs a customer chat assistant on the Messages API and plans a nightly job in which an agent classifies the day's support tickets using the same model. The developer assumes that the job draws on some separate capacity. It is a workflow run in Claude Managed Agents (beta): a program written by the agent that runs many agents in session threads.

The capacity is shared. Model requests from a run's threads count toward the organization's Messages API rate limits for the model each thread uses, together with its other traffic. Ticket classification and live chat on one model thus draw on the same limits. Before scheduling the job, the developer should leave room for the run within those limits, or request higher limits.